**From a whole document to numbers**

A vector database stores and compares lists of numbers, so a document needs two transformations before a RAG (retrieval-augmented generation) system for Claude can search it. The text is first divided into pieces of manageable size. Each piece then passes through an embedding model, which returns a numerical representation of it. The division is called chunking, the numerical results are called embeddings, and these two operations open the RAG pipeline in that order.